**Connected Google Drive to Claude. Is that the one to use for finding an email or checking my meetings?**

No. The Google Drive connector is for your files: Claude uses it to search your Drive, read what it finds, and make changes such as creating a file. Email and calendar each have a separate connector.

To have Claude search your email, use the Gmail connector. To have it search your calendar, use the Google Calendar connector. So a request like finding a design brief and summarizing its open decisions suits Google Drive, while looking for a message belongs to Gmail and looking for an event belongs to Google Calendar.